**Worked example: reviewing one company with D&B Finance Analytics and Claude**

This example follows a credit analyst using D&B Finance Analytics, the Claude marketplace listing for commercial credit decisioning and portfolio risk workflows, which draws on D&B data and analytics. A D&B Finance Analytics license is required before any of these steps. The prompts are the listing's own examples, arranged here into one review, and bracketed names are placeholders to fill in.

Step 1 is the credit recommendation. The analyst asks for both the figure and the reasons behind it:

"What is the recommended credit limit for [Company Name], and what factors contributed to that recommendation?"

Step 2 widens the view to business risk, covering three kinds of information in one request:

"Summarize the financial risk, payment behavior, and predictive risk indicators for [Company Name]."

Step 3 looks at ownership and corporate linkage, meaning how the company is owned and which entities are related to it:

"Show the ownership structure and related entities for [Company Name]."

Step 4 moves from reading to acting on the portfolio. A single prompt asks for three operations: creating a folder, moving the company into it, and assigning an Alert Profile to that folder.

"Create a folder named [Folder Name], move [Company Name] to the folder and assign Alert Profile [Alert Profile Name] to the folder."

The first three prompts ask for information about the company, while the fourth asks for a change to how the portfolio is organized.